Reading the logs of his dental clinic's scheduling bot, Marcus sees the same sequence again and again. A receptionist asks for two reminders on one date. Claude requests the first, his server runs it and replies, and only then does Claude request the second in another message. He suspects a bug in his own loop.

The Claude Academy course "Claude with Google Cloud's Vertex AI" describes this pattern as typical of tool calling. Claude could return both tool use blocks (its requests to run a function) in one response, but it often makes the first call, waits for the result, and sends the second call in a follow-up message. When the operations could have run simultaneously, that back-and-forth is unnecessary. The course's remedy is a batch tool, a special tool that Marcus defines himself and that accepts a list of other tool calls to execute.